A researcher works on a remote build server over SSH from Claude Desktop on third-party (3P), on a version before 20.3155.0 and without the Enterprise Admin Console. Her administrator told her that Claude Code makes no plugin updates in SSH sessions on that version. Still, the server session is running a newer plugin than it did last week.

Both observations are correct. Claude Code didn't update the plugin on the host. A local Code session on her laptop updated it, and Claude Desktop copies the device's enabled plugins to the host when an SSH session starts, so the new version traveled along.

To keep such changes from reaching the server, the administrator stops the updates in local Code sessions. The Claude Desktop keys for that are `disableAutoUpdates` or `disableNonessentialTelemetry` set to `true`, and `userPluginMarketplacesEnabled` set to `false`. Each one also has another effect.